Two dollars per million input tokens and ten dollars per million output tokens were introductory rates that Anthropic announced as valid through August 31. At those rates, a workload of one million input tokens and one million output tokens comes to $12. The model that launched with this time-limited pricing was Claude Sonnet 5 (`claude-sonnet-5`).